**Q: I saw something called video-sdk/windows mentioned alongside Claude plugins. What is it, and where does it come from?**

It is a skill inside the Zoom plugin, a partner-built Claude plugin for planning, building and debugging Zoom integrations. The plugin lives in Anthropic's knowledge-work-plugins repository on GitHub, under `partner-built/zoom-plugin`. The subject of the video-sdk/windows skill is the Zoom Video SDK for Windows, which it describes as "C++ integration for video sessions, raw audio/video capture, screen sharing, recording, and real-time communication." Its overview file, `windows.md`, is short and sends readers to `SKILL.md` for the complete Windows development guide and to `references/windows-reference.md` for the API documentation.